Nadia is building a search screen for a telecom support desk. She wants to show roughly how many tickets match, warn about malformed queries and offer hints while agents type.

Jira Cloud's issue search, `/rest/api/3/search/jql`, returns no total, so the `jira-api` skill in Anthropic's anthropics/claude-tag-plugins repository points to helper endpoints for JQL, Jira's query syntax. `POST /rest/api/3/search/approximate-count` gives a fast approximate count and responds with `{"count"}`:

```
POST /rest/api/3/search/approximate-count
{"jql":"..."}

POST /rest/api/3/jql/parse
{"queries":["..."]}
```

The second call validates JQL and shows its parsed structure. For typing hints, `GET /rest/api/3/jql/autocompletedata` lists JQL fields, functions and reserved words. `GET /rest/api/3/jql/autocompletedata/suggestions` suggests field values from the parameters `fieldName` and `fieldValue`. Nadia should label the number on screen as an estimate, because the count is approximate.